**Review notes: improving a QA request for Claude's computer use**

A teammate wants Claude to test a React component that offers autocomplete when a user types `@` to mention a file or resource. The plan relies on computer use, the feature through which Claude controls a desktop and operates an interface directly. The draft instruction reads:

```
Try out the mention feature and see if it's okay.
```

**Comment 1: say exactly what to test.** Instructions for computer use should be specific about what Claude is to test or accomplish, and "try out" names no behavior.

**Comment 2: define success.** Every task needs clear success criteria. "Okay" gives Claude nothing to mark as passed or failed.

**Comment 3: split the work.** Complex workflows should be broken into smaller, manageable steps. For QA, that means handing Claude specific test cases to run in place of your own manual pass through each scenario.

A revision that addresses all three comments:

```
Run these test cases:
1. Verify that typing "Did you read @" displays autocomplete options.
2. Test that pressing Enter properly adds a mention to the text area.
3. Check that pressing backspace after adding mentions shows the
   autocomplete list in the correct position.
```

Each line now pairs one action with the result that counts as a pass.

**Comment 4: state where it runs.** The plan does not mention an environment. Computer use should always run in isolation, which keeps personal data and system security safe while Claude interacts with the application.

**Comment 5: assign the follow-up.** Someone should review what Claude reports and confirm the important results by hand.